**The one platform where the earlier computer use tool still works**

Teams running computer use through Amazon Bedrock can keep their `computer_20251124` tool entry when moving to Claude Fable 5.2 or Claude Mythos 5.2, although Claude Fable 5.2 returns a 400 error for it everywhere else. For InvokeModel API calls, the beta opt-in travels inside the request body, as an item in an array:

```json
{"anthropic_beta": ["computer-use-2025-11-24"]}
```

The array is named `anthropic_beta`, and the item to include is `computer-use-2025-11-24`.